**We picked up a conversation that another account started, using Claude Sonnet 5.6. The call succeeded, yet Claude seemed unaware of its earlier reasoning. How can that happen with no error?**

One possible cause is the standing of the other account. A thinking block holds Claude's reasoning from an earlier turn. When another account produced the block and that account is no longer in good standing, the API can drop it. The drop doesn't fail the request, and Claude Sonnet 5.6 answers without that block's reasoning.

The response's `input_transformations` lists thinking blocks that the API dropped or let through. This rule also covers requests to Claude Fable and Claude Mythos models, Claude Opus 5.6, 5.5, and 5, Claude Sonnet 5.5, and Claude Haiku 5.5.